Xero, QuickBooks Online and NetSuite are the connected ERP (enterprise resource planning) systems to which the TRES Finance plugin for Claude Code can sync a matched TRES ledger transaction. Before the sync, the transaction is matched to an open ERP invoice or bill on the AP/AR (accounts payable/receivable) side, a payment account is chosen from the chart of accounts (COA), and fiat values may be aligned as an optional step. The skill covering this flow is `tres-invoice-bill-matching`.